# Human connection in the design of Ask Aya

Domestic workers, meaning nannies, house cleaners, and home care workers, often work in isolation and have no HR department. The National Domestic Workers Alliance (NDWA) built Ask Aya, an AI support tool that runs on Claude, for this workforce. In a Q&A with Anthropic, NDWA's leaders repeatedly described the tool as a route to other people.

One such route is staffed by NDWA itself. Laura Liibbe, the organization's senior director of product, said NDWA has a fully staffed worker experience team. When someone reaches a point in a high-stakes situation, Ask Aya can offer a referral in the chat and also tell the worker to contact that team for 1:1 help. Those referrals are the basis on which NDWA connects with the individuals.

Liibbe cautioned that such a system is difficult to build, even though using AI to scale impact work can look easy. A durable digital product, in her description, is embedded in an organization, connected to the rest of a human-centered ecosystem, and verifiably accurate and helpful in the information it provides. Getting there is a deep process that draws on human capacity, subject matter expertise, trust, and real internal processes.

Co-founder and President Ai-jen Poo extended the idea from staff support to community among workers. She said that connection to a collective voice produces a different outcome, for the individual and for the whole workforce, than a worker can negotiate on their own. Describing the goal beyond negotiation, she said: "Anybody can get information. It's about what that information leads you to, and what we're trying to lead people to is each other."